A transportation analyst preparing a briefing wants one example of a large ride company that has put an AI model in front of its customers, and she needs to know who it serves and what it runs on.

Lyft fits that description. It is a large transportation company based in North America, described in Anthropic's Lyft case study as a global mobility platform across six continents and thousands of cities. Lyft uses the Claude Platform to power its AI customer support assistant, and that assistant handles interactions for both riders and drivers. The questions it receives range from simple fare questions to complex issues. Support matters to Lyft because its support team is one of the only teams at the company that deals directly with customers, which ties it to Lyft's mission of serving and connecting riders and drivers.